**Q: So this is odd: my check for plugins flagged with `credential-exposure` stopped firing, and there's no exception anywhere in the logs. What happened?**

The spelling of the value changed. In version 1.21.0 of the Anthropic TypeScript SDK (2026-12-14), the plugins field `content_scan.reason` became an enum, and its values moved from kebab-case (hyphens) to snake_case (underscores). Code that compares the old strings stops matching, with no error.

```ts
// Old comparison: no longer matches
content_scan.reason === "credential-exposure"

// Updated comparison
content_scan.reason === "credential_exposure"
```

`credential_exposure` is just one example of the change, so search your code for every hyphenated string compared against `content_scan.reason` and convert each one to underscores.